Biomedical papers can be found through PubMed, and open access ones through Europe PMC. OpenAlex holds scholarly works, Crossref supplies DOI registration and metadata, Semantic Scholar offers AI-powered literature analysis, and OpenTargets gives insights for choosing drug targets systematically. Claude's route to these externally owned literature and knowledge bases is the ToolUniverse integration, a Claude Desktop App desktop extension that only integrates them and does not guarantee their content or availability.